**Runbook: quieting or shutting off risk detection**

Use this runbook on a self-hosted Claude Managed Agents server when risk detection, the feature that reviews and flags agent sessions, should send less mail or stop altogether. Pick the smallest step that meets the need.

**Before any edit.** On Docker Compose and Kubernetes, make changes in the server's settings file, not through environment variables. A dotted key is written as nested levels, and it joins an existing section of that name if the file has one. On Kubernetes the settings sit under `config` in your existing `server` block. Apply the change after every edit.

**Step 1: one person wants no more email.** An administrator removes that address from `mail.recipients` and applies the change.

**Step 2: nobody should get email.** Remove the whole `mail` section. Don't empty the list, because the server won't start with an empty `mail.recipients`. Don't strip credentials piecemeal either: with an explicit `serve: true`, a `mail` section holding only one of `mail.username` and the password blocks startup.

**Step 3: the server should stop offering the feature.** By default, `risk_detection.serve` (`CMA_RISK_DETECTION__SERVE`) is on if the server can run it. Set it to `false`, shown here for Kubernetes:

```yaml
server:
  config:
    risk_detection:
      serve: false
```

**Warning about stored data.** Turning off risk detection is no way to rescue reviews. If `risk_detection.retention_age` has been set, deletion of reviews and past checks starts about a minute after that change is applied, continues when risk detection is turned off, and can't be reversed.